**Q: Every time I tweak the system prompt I call `agents.create()` again. Now there are dozens of agents in my account. Normal?**

It works against the design of Claude Managed Agents (beta). Creating an agent is the required first step, since every session must reference one, but you do it once and store the ID. Later changes are updates:

```
POST /v1/agents          # once, at setup
POST /v1/agents/{id}     # whenever the config changes
POST /v1/sessions        # every run
```

Agents are versioned. An update that changes the config produces a new immutable version; running sessions stay on the version they pinned, and new sessions get the latest unless they pin one with `{type: "agent", id, version}`. If the agent is managed through `ant apply`, edit its file and re-run instead, because an outside update makes the next `ant apply` refuse to run.